**How can I see what tags a claude.ai project has right now?**

*New to this. I want to look before my script changes anything.*

Retrieve the project's tags with its ID. Project tags are labels, such as `cost_code` set to `CC-4410`, that Claude Enterprise organizations put on projects, and the Admin API for them is in beta. In the Python SDK:

```python
import anthropic

client = anthropic.Anthropic()

project_tags = client.beta.organization.apps.projects.tags.retrieve(
    "claude_proj_01KGp4eZNug9ri4kE35RSppq"
)

for key, value in project_tags.tags.items():
    print(f"{key}: {value}")
```

The response has the same form as an update's: a `project_tags` object with `claude_project_id` and a `tags` map. When the project has no tags, `tags` is `{}`. The same call is useful afterward to check a change. `GET` requests need the `read:project_tags` scope on your Enterprise Admin API key.